One team's batched Claude requests might hit the cache on 98 percent of occasions while another team's manage only 30 percent, and both outcomes are within what users typically see. Traffic patterns account for the difference. Hits are best-effort, so no particular figure is promised, even inside that span. These numbers are the typical cache hit rate for prompt caching when it is used with the Message Batches API.